**Comparison: what Claude Managed Agents does and what NVIDIA OpenShell does**

Anthropic's post of September 28, 2026 presents these two products as separate layers of protection for AI agents. Both add limits outside the model, on top of the safeguards inside it.

| | Claude Managed Agents | NVIDIA OpenShell |
|---|---|---|
| Maker | Anthropic | NVIDIA |
| What it is | A suite of composable APIs for building and deploying production-grade agents at scale | Open source secure runtime software |
| Role | Does the work and holds the credentials | Sets what an agent can reach |
| Main function | Handles secure sandboxing, authentication and tool execution for the customer | Governs and monitors all agent behavior, enforcing policies for every action |

The two protect by different means. Managed Agents keeps things apart: the agent loop runs on a separate server from the sandbox, which is the isolated environment where work is done, and passwords and access keys stay in a separate vault that keeps them out of the agent's sight. OpenShell is designed to control what the agent can execute and reach while it works.

OpenShell also has a policy prover, which confirms by mathematical proof what an agent can reach under a team's written rules. Anthropic suggests that it comes after a team has started with narrow permissions, reviewed OpenShell's log and used Claude to tighten the rules toward the least access a task needs. The software carries the Apache 2.0 license and can be found on GitHub and NVIDIA's developer resources page.

Anthropic calls the layers modular, so a company can adopt the ones that suit its setup. Each is designed to enforce its limits independently, so that protection does not rest on one layer alone.